The Zoom Commerce API has 33 endpoint operations, 31 path templates and 8 tags, according to the Commerce reference in the partner-built Zoom plugin (anthropics/knowledge-work-plugins). Tags group the operations as follows: Account Management has 4, Billing 3, Deal Registration 5, Order 4, Platform 3, Product Catalog 3, Quote 6 and Subscription 5.